Verifying group and role assignments is the check that comes before migrating Claude Enterprise members to custom roles. It confirms that every member scheduled for migration belongs to at least one group, and that the group is assigned to a custom role (a role whose capabilities the organization defines). The check matters because a member who is migrated without group or role coverage loses access to all governed features.